**Why set telemetry variables on each device? I thought our Claude for Government organization settings covered Claude Code from the start.**

They arrive later than that. An organization's settings reach the Claude Code command-line tool (early access in Claude for Government) only after a user has signed in. Four required variables in the `env` block of the device's managed settings cover the time before sign-in:

```json
"CLAUDE_CODE_DISABLE_NONESSENTIAL_TRAFFIC": "1",
"DISABLE_TELEMETRY": "1",
"DISABLE_ERROR_REPORTING": "1",
"CLAUDE_CODE_DISABLE_OFFICIAL_MARKETPLACE_AUTOINSTALL": "1"
```

Together they keep several things off from the first launch: the release-notes download, update checks, automatic setup of the official plugin marketplace, and usage telemetry and error reporting to Anthropic. Signing in doesn't turn them back on; all of them stay off afterward.